# Comparing Vercel's Security and Governance Products

Four products in Vercel's Claude Marketplace listing carry a security or governance claim: Sandbox, Passport, Connect, and Firewall. They differ in what they act on. Each description below is Vercel's claim as the listing gives it.

**Vercel Sandbox acts on code.** It is one of the Vercel primitives, or components, that plug in to Claude, and its stated purpose is running Claude-generated code quickly and securely.

**Vercel Passport acts on entry to an app.** It automatically gates every app behind the organization's identity provider, abbreviated IdP.

**Vercel Connect acts on what a user can reach through an app.** It mints tokens for the app that are short-lived and scoped, and that map back to a user's permissions. The listing gives the goal as "so a user never accesses systems and data they shouldn't."

**Vercel Firewall acts on the deployed app.** When an app is deployed, Firewall secures it automatically. The listing pairs this with Vercel CDN, a content delivery network that it says keeps every deployed app milliseconds away from the user.

Passport and Connect are the closest pair, since the listing groups them under "Govern & secure apps created with Claude." Passport places the identity provider in front of the app, and Connect ties the app's tokens to an individual user's permissions. Sandbox sits in a separate group about plugging primitives in to Claude, and Firewall is introduced in the group about turning an idea into an app.